**Helm reported success, yet the tunnel URL fails**

Pod logs are the next stop when a request from Anthropic's side cannot get through a Kubernetes-hosted MCP tunnel after install. This applies to tunnels deployed with the Anthropic Helm chart, part of a Claude Platform research preview. Select each container in turn with `-c`:

```bash
kubectl -n mcp-tunnel logs deploy/mcp-tunnel -c cloudflared
kubectl -n mcp-tunnel logs deploy/mcp-tunnel -c mcp-proxy
```

Both `cloudflared` and `mcp-proxy` run in the Deployment named `mcp-tunnel`.